**Support reply: "We removed the advisor and our worker agents vanished"**

> Our Claude Managed Agents coordinator had three workers and an advisor. We updated it with `multiagent: {"type": "multiagent_20261001", "advisor": {"type": "disabled"}}`. The advisor is gone, and so are the workers.

Your agent was on the older `coordinator` multiagent type, and the block you sent names the newer `multiagent_20261001` type. Claude Managed Agents (beta) treats that as a change of type, which replaces the whole `multiagent` block. The `agents` list holding your workers was dropped. `subagents` and `workflows` also took their defaults, so both are now on, even if you never meant to use them.

The block you sent is correct for exactly one kind of agent: one whose type is already `multiagent_20261001`. Look at the type before sending it next time.

For any other agents you still have on `coordinator`, choose by what the `agents` list contains:

- If it has workers as well as the advisor, send the `multiagent` block again with the type still `coordinator`, listing every entry except the advisor.
- If the advisor is the only entry, send `"multiagent": null`.

The agent you updated is now on `multiagent_20261001`, and a different rule applies to it. Leaving `advisor` out of an update removes nothing, because the agent keeps whichever advisor it has. Should you enable an advisor on it again and later want it gone, state that with `"advisor": {"type": "disabled"}`. So the two types differ: on `coordinator` you remove the advisor by resending the list without it, and on `multiagent_20261001` you remove it with the explicit `disabled` value.